The morning after his company's Primary Owner finished the HIPAA change in Claude Enterprise, Darius, a backend developer, expected to start coding sessions from his browser. Nothing new had appeared, and he assumed the change had failed.

It hadn't. Applying the unified HIPAA configuration, an organization setting on Enterprise plans, doesn't turn any cloud feature on. Four features need two conditions before the organization's Business Associate Agreement (BAA) with Anthropic covers them: unified Claude (chat and Cowork in one experience), Claude Code cloud sessions such as Claude Code on the web, scheduled tasks that run in the cloud, and Remote Control. The configuration must be applied, and an Owner must have the feature turned on.

Darius needs to ask an Owner to turn on cloud sessions. With the configuration already applied, the BAA covers them once they are on.